**Catching a plugin that claude.ai would refuse**

claude.ai refuses a plugin that has files in its `bin/` folder. A plugin author can learn of this problem from Claude Code itself, starting with version 2.1.336. The check produces a warning by default and a failure when the `--strict` option is passed. It is part of the `claude plugin validate` command.